**Mid-wait, a chat message comes in and the deploy job isn't finished. Is plain "No news" enough as my answer to `wait`?**

Anthropic recommends more than that. With async tools on the Messages API, `wait` is the tool that Claude calls when it has nothing to do until a running call reports. Stop holding the wait call and answer it. If a call stays running, extend the answer's `content` with a space and the recommended text:

```json
{
  "type": "tool_result",
  "tool_use_id": "toolu_02",
  "content": "No news. The wait ended after 45 seconds. If a message from the user follows that you have not answered and it needs a tool call, make that call now. Otherwise write your reply in a response with no call, even if you can only say that the work is still running. Do not call wait in that response."
}
```

The user's own text goes last in the same message, after any late results. The API doesn't check the wording of the answer.